**We usually add cost codes to projects at month end, just before billing. That picks up the whole month's spend, doesn't it?**

It doesn't. In Usage and Cost Analytics API reports by project tag, usage counts toward whatever value the claude.ai project had at the moment the usage occurred. A project tag is the label your organization puts on a project, with a key like `cost_code` and a value like `CC-4410`. Setting it at month end leaves the earlier usage where it was, under a `null` value if the project had none. Changing or removing a tag doesn't move earlier usage either.

For chargeback, tag each project before anyone starts working in it. Grouping by project tag is in beta and available only to Claude Enterprise organizations with access to project tags.